**A conversation about Claude strict tool use, between two developers**

"I set `strict: true` so that Claude's tool inputs match my JSON Schema," the first developer said. "Is that limited to the Claude API?"

"No. The Messages API also offers strict tool use on Microsoft Foundry and on Claude Models on Google Cloud, in both the Anthropic-managed and the Google-managed version. You can use it on Claude Platform on AWS, Amazon Bedrock and Amazon Bedrock (bedrock-runtime) as well."

"What becomes of my prompts afterward?"

"Prompts and responses aren't held once the API has responded, apart from two cases. One is a model whose own data retention requirements apply. The other is retention that's needed to comply with law or to combat misuse."

"And the tool schema is treated the same way?"

"It isn't. The schema is cached for up to 24 hours since last use, separately from the messages. That matters in HIPAA workloads. Strict tool use is HIPAA eligible, but protected health information, or PHI, can go only in prompts and responses, where HIPAA safeguards protect it. A tool's schema definition is off limits."

"How would PHI end up in a schema at all? It's only types."

"An `input_schema` carries text of its own. Property names are text you write. So are the allowed values under `enum`, a fixed value under `const`, and a regular expression under `pattern`. All four have to be free of PHI."

"So a record-specific value can't be listed as an `enum` option if it's PHI."

"Correct. Declare the field generically and let the value travel in message content."